**`tools.mcp_toolset.configs`**

`configs` is the list of per-tool overrides inside an `mcp_toolset` entry of the Anthropic Terraform provider's `anthropic_beta_agent` resource. Every item requires `name`, a string of 1-128 characters giving the name of the MCP tool to configure. Two attributes are optional: `enabled`, a Boolean for whether the tool is enabled, and `permission_policy`, the tool's permission policy. Each of them overrides the matching setting in `default_config`, which holds the defaults for all tools from the server.

```terraform
mcp_toolset = {
  mcp_server_name = "example_server"
  configs = [{
    name              = "example_tool"
    enabled           = true
    permission_policy = { always_allow = {} }
  }]
}
```